To chart how much output each department consumes, an internal FAQ bot guesses token counts from the word count of every streamed answer. The developer would prefer the real figure and isn't sure where a streamed reply keeps it.

A streamed Claude API response offers token usage in two places. The first is the `message_delta` event, which carries message-level updates, including usage information. The second is the message that the Python SDK returns from `stream.get_final_message()`:

```python
with client.messages.stream(
    model="claude-opus-5-6",
    max_tokens=64000,
    messages=[{"role": "user", "content": "How do I book a meeting room?"}]
) as stream:
    final_message = stream.get_final_message()
    print(final_message.usage.output_tokens)
```

For this Claude Opus 5.6 bot the second route is simpler, since the SDK assembles usage itself. Code that calls `messages.create()` with `stream=True` gets no accumulated final message, so `message_delta` is its place to look.